**Hex codes for the Desert Rose palette in theme-factory?**

There are four colors in the Desert Rose theme of the theme-factory skill in Anthropic's anthropics/skills repository on GitHub:

- Dusty Rose is `#d4a5a5`.
- Clay is `#b87d6d`.
- Sand is `#e8d5c4`.
- Deep Burgundy is `#5d2e46`.

The file `skills/theme-factory/themes/desert-rose.md` lists these four, in that order, under its "Color Palette" heading, and pairs each hex value with a short note on the role the color plays in the theme.